# Decision guide: does this service account need an explicit workspace role?

The Claude API's beta endpoint `POST /v1/organizations/workspaces/{workspace_id}/service_accounts` (Create Service Account Workspace Member) adds a service account to a workspace with a role, using an OAuth access token with the `org:admin` scope. Four questions settle whether and how to call it.

**Is either side archived?** If so, the call fails. A request aimed at an archived workspace gets HTTP 400, and an archived service account is rejected because it cannot be added.

**Is the target the default workspace?** All service accounts are members of it already, implicitly, with the role `workspace_user`. When that role is enough, the account has it without a call. When a particular role is wanted in the default workspace, add the account explicitly and name that role.

**What must the account be able to do?** The answer drives the choice of `workspace_role`, since the role sets the account's abilities in that workspace. For an account that authenticates through federation, the same role also decides which workspace-scoped permissions it can be granted, so both uses need to be considered together.

**Which value goes in the request?** The `BetaNoBillingWorkspaceRole` type offers exactly four strings: `"workspace_user"`, `"workspace_restricted_developer"`, `"workspace_developer"` and `"workspace_admin"`. A body that makes an account a developer in the workspace looks like this:

```json
{
  "service_account_id": "svac_01SDCCSbTxrXDpWc1phhtcfK",
  "workspace_role": "workspace_developer"
}
```